Looking for the place to register or check an AWS KMS key on Claude Platform? Go to platform.claude.com/data-controls/retention#encryption-keys, which opens the Claude Console's Data retention page. Should no key settings show up there, switch the dropdown menu at the top of the page to **Organization**. The section you're after is titled **Encryption keys**, and it is where customer-managed encryption keys (CMEK) are managed.